**Simplest plan I can think of: point the old self-hosted Claude Managed Agents server at today's configuration. Any reason that fails?**

Yes: the old server can't start if it finds a setting from a later release. A rollback therefore runs on the files you had before the upgrade. On Kubernetes, place the old server values file and each old sandbox values file in the top directory of the old release's archive. On Docker Compose, use `.env` and `compose.config.yaml` in the old Compose directory, where the stack ran before. Those files still need edits, because they can give back access that you later removed. Repeat changes to `auth.issuers`, removed access, replaced credentials and the egress gateway in them.